**Q: I'm new to the Claude Message Batches API. Is there a way to choose which part of the world my requests get processed in, and what happens if I say nothing?**

Set `inference_geo`. It's an optional string (or null) that goes inside the `params` object of an individual request sent to the beta `POST /v1/messages/batches` endpoint, and it names the geographic region where inference processing takes place. Because it lives in `params`, you specify it request by request within the batch.

When a request leaves `inference_geo` unspecified, the Claude API uses the workspace's `default_inference_geo` setting. If that workspace default is already the region you want, you can omit the parameter.